**Were calendar tasks a weak spot for Claude on Lindy's agent platform?**

No, it was the reverse. In Anthropic's case study on Lindy, which names Claude Sonnet 3.5 as the default model for Lindy's AI agents, calendar handling and natural language conditions are described as two areas where other models struggled and which became Claude's strengths. Lindy's team also found Claude particularly strong at handling deeply nested data structures that require nuanced reasoning. These observations come from Lindy's experience running Claude on its automation platform, where agents do work such as scheduling.